The product-legal plugin's `cold-start-interview` skill (Anthropic's anthropics/claude-for-legal repository) includes advice for non-lawyers without regular attorney access who need to find a lawyer. It names the professional regulator's referral service as the fastest starting point: the state bar in the US, the SRA or Bar Standards Board in England & Wales, the Law Society in Scotland, Northern Ireland, Ireland, Canada or Australia, or the equivalent in the user's jurisdiction. The skill notes that many offer free or low-cost initial consultations.